A network administrator at a manufacturer received a ticket: a developer's agent needed to reach a tool server that lives on the internal network and has no public address. His first question was which inbound port he would have to open.

With MCP tunnels, the answer is none. Anthropic announced them as a research preview on the Claude Platform at Code w/ Claude London 2026. They let agents reach Model Context Protocol (MCP) servers inside a private network without exposing those servers to the public internet. The customer deploys a lightweight gateway, and that gateway makes a single outbound connection. Because the connection goes outward, there are no inbound firewall rules and no public endpoints. Traffic is encrypted end to end.